**From a bare count to a list of schema problems**

Kwame publishes an open-source MCP (Model Context Protocol) server for recipe search. When he lists its tools from the command line, he sees a one-line count of schema portability problems, with no hint of where they are. His pipeline has no check for them either.

In the MCP Inspector CLI, adding `--strict` to `--method tools/list` reports tool-schema portability problems in full on stderr, with the path, the issue and a suggested fix. The run exits `6` if any finding is error-severity, which lets a CI job fail on it. Without `--strict`, only the count is printed. Under `--format json`, the findings are folded into the output as `schemaFindings`.

```bash
mcp-inspector --cli <server> --method tools/list --strict > /dev/null
```

Here `<server>` stands for the target, such as `node build/index.js` for a stdio server.